Two spreadsheets in the same claude.ai chat can land in different arrays, since file type doesn't decide placement in the Claude Compliance API (available to Claude Enterprise organizations). If the user attached the spreadsheet, it appears in the form claude.ai stored it, alongside any images, documents, PDFs or pasted text, under `files`. If the assistant built it with a tool mid-conversation, it sits with other tool output like PDFs or slide decks under `generated_files`. Note that an assistant message's `files` may additionally list files Claude handed over from a session in the cloud.